# Decision guide: which Claude Code sandbox mode should you pick?

Bash sandboxing in Claude Code restricts where Claude's shell commands can write and what they can connect to. Turning it on means choosing a sandbox mode, and the `/sandbox` panel offers two.

**What the choice changes.** A sandbox mode controls how often Claude Code asks you to approve sandboxed commands. It doesn't make the sandbox tighter or looser, because the two modes enforce identical limits. Base the decision on how much you want to review.

**Do you want to keep reviewing commands?** Pick **Sandbox commands, with regular permissions**. Claude Code then asks for approval whenever your permission rules and permission mode call for it. This mode is the default.

**Do you want fewer interruptions?** Pick **Sandbox commands, with auto-allow**. Claude Code approves most sandboxed Bash commands on your behalf. It doesn't approve all of them: some commands can still prompt, including any that match an ask rule, a permission rule that requests your approval. With the ask rule below in place, a matching push can still stop for your answer.

```text
Bash(git push *)
```

**What auto-allow costs you.** Inside the folders that sandboxed commands can write to, Bash commands can change or delete files without a prompt. A second risk follows from the first. A script that a command writes into one of those folders can later run outside the sandbox, for example when Claude asks to rerun it unsandboxed or when you run it yourself. If you want your permission rules to decide when you review such writes, stay with regular permissions.